The income statement structure in the 3-statement-model skill's formula reference (anthropics/financial-services) opens with Net Revenue and its growth %. Subtracting Cost of Revenue gives Gross Profit. S&M (sales and marketing), G&A (general and administrative), R&D, D&A (depreciation and amortization) and SBC (stock-based compensation) are then deducted to reach EBIT, earnings before interest and taxes. Cost of Revenue, S&M, G&A, R&D and SBC each carry a "% of Net Revenue" line, while Gross Profit, EBIT, EBITDA and Net Income each show a margin.